**Q: I streamed a turn with the message thread helper in a Claude SDK. Where's the complete response afterward?**

That depends on the language. With message threads (the Claude API beta `message-threads-2026-08-12`, which holds a conversation on the server between requests), three SDKs give you the finished response from the stream object and four give it from the thread object.

| SDK | Finished response |
| --- | --- |
| Python | `stream.get_final_message()` |
| TypeScript | `stream.finalMessage()` |
| Ruby | `stream.accumulated_message` |
| C# | `thread.LastMessage` |
| Go | `thread.LastMessage()` |
| Java | `thread.lastMessage()` |
| PHP | `$thread->lastMessage()` |

C# uses a property with no parentheses, while Go, Java and PHP use a method call. The helper records the response when the stream reaches `message_stop`, so read the stream to its end.